The Binder Gauntlet control back-test, section 1 of `binder-gauntlet/backtests.md`, put 26 public sequences, known binders and non-binders, through a structure-prediction screen against the PD-L1 sample target. The screen used ESMFold2 in two configurations and Protenix, with five seeds per program. Running all 26 sequences took under an hour on one data-centre GPU.